**The item page for a member-created plugin or skill**

The item page for a plugin or skill that a member created for themselves gives three pieces of information in Claude **Organization settings**, on Team and Enterprise plans. It names who created the item, shows who that member has shared it with, and displays any request to publish it. An Owner opens it by selecting the item's row on the **Inventory** tab or **Plugins** page.